Tomasz maintains three repositories and runs Claude Code cloud sessions on all of them. His static documentation site needs nothing from the internet, his Node service needs npm packages and one internal API, and his scraper has to fetch pages from sites he can't predict.

Every cloud session runs in a cloud environment, and each environment sets one level in the **Network access** field of the environment dialog. Tomasz can give each repository an environment with a fitting level:

- **None** gives no outbound network access through the session's network, which suits the documentation site.
- **Limited** allows the default allowlist of package registries, GitHub, and cloud SDKs while **Allow package managers** is checked, plus any domains he lists. That covers the Node service.
- **Full** allows any domain, which the scraper needs.

Cloud sessions are available on Pro, Max, Ultra, and Team plans, and to Enterprise users whose seat includes Claude Code.